To learn where a member's effective spend limit came from, such as a seat tier, an RBAC group or the organization as a whole, an administrator reads the inherited-from scope on the row. `GET /v1/organizations/spend_limits/effective`, a beta Claude API endpoint for Claude Enterprise organizations only, returns it as `source`. Seven scope types are defined for both `source` and `scope`. Five add an identifying field: `user_id` for `user`, `seat_tier` for `seat_tier`, `rbac_group_id` for `rbac_group`, `service` for `organization_service` and `workspace_id` for `workspace`. The other two types are `organization` and `usage_tier`.